It is the morning after launch at a marketing agency, and Sofia, the operations lead, wants to see whether staff tried handing tasks to Claude. She does not write code and would like to compare the activity with the agency's other Claude use on one screen.

The admin dashboard, which is the org analytics view in claude.ai, covers this. It shows Claude Cowork alongside Chat and Claude Code, from active users to Cowork sessions. Its data refreshes daily, so yesterday's data is available today.

Sofia opens org analytics and reads launch day's figures. A workshop she is running this afternoon will appear in tomorrow's data. Where members have the unified Claude experience, the dashboard reports their chat and Cowork usage under `Chat and Cowork unified`. Real-time, event-level telemetry for Cowork sessions comes from a separate route, an OTEL endpoint.